**Q: What's the worst case if I leave `subject_prefix` out of a Claude API federation rule for Okta?**

Someone else's app gets a token meant for yours. In Workload Identity Federation (WIF), a federation rule decides which incoming Okta tokens Anthropic accepts. All service apps under the same Okta authorization server share one issuer, so the issuer can't tell them apart. A rule with no `subject_prefix` matches every service app on that server, and any team able to register one could obtain a federated Anthropic token.

What does differ per app is the `sub` claim. For a service app using `client_credentials`, Okta sets `sub` to the app's Client ID. Put that full Client ID in `subject_prefix`, with no trailing `*`, inside the rule's `match` block.